# How the Claude Desktop preview starts a dev server

The Code tab of the Claude Desktop app can preview a running app in its Browser pane. The instructions for starting that app live in `.claude/launch.json`, at the root of the folder selected for the session. Each entry in the file's `configurations` array describes one server, and an entry can launch its process in two ways.

The first way goes through a package manager. The `runtimeExecutable` field names the command, and `runtimeArgs` lists the arguments passed to it. An entry with `"runtimeExecutable": "npm"` and `"runtimeArgs": ["run", "dev"]` runs `npm run dev`. A Next.js app that uses Yarn and listens on port 3000 follows the same pattern:

```json
{
  "version": "0.0.1",
  "configurations": [
    {
      "name": "web",
      "runtimeExecutable": "yarn",
      "runtimeArgs": ["dev"],
      "port": 3000
    }
  ]
}
```

The second way suits a standalone script that should run with `node` directly. Here the `program` field takes the place of `runtimeExecutable`, so `"program": "server.js"` runs `node server.js`. Extra flags go in `args`, which is used only when `program` is set:

```json
{
  "version": "0.0.1",
  "configurations": [
    {
      "name": "server",
      "program": "server.js",
      "args": ["--verbose"],
      "port": 4000
    }
  ]
}
```

The address that the preview opens is `http://localhost:<port>` by default, which means `http://localhost:4000` for the script above. Some servers need a different address: those that require local HTTPS, apps that use `*.localhost` subdomains, and apps that sign the user in through a redirect. The `url` field covers these cases. An entry with `"port": 8443` and `"url": "https://localhost:8443"` opens the preview over local HTTPS.